# Choosing a path for filling a PDF form in the research-agent demo

The research-agent demo in the GitHub repository anthropics/claude-agent-sdk-demos includes a pdf skill, and its file `research-agent/.claude/skills/pdf/FORMS.md` gives Claude a procedure for filling out PDF forms. It opens with a warning: "CRITICAL: You MUST complete these steps in order. Do not skip ahead to writing code."

## The first decision

Every form-filling task begins by checking whether the PDF has fillable form fields. The check runs from the directory that holds FORMS.md:

```
python scripts/check_fillable_fields <file.pdf>
```

The result sends Claude to either the "Fillable fields" instructions or the "Non-fillable fields" instructions.

## If the PDF has fillable fields

1. Extract the field information into a JSON file.
2. Convert the pages to PNG images and study them to determine what each field is for.
3. Write a `field_values.json` file with the value to enter in each field.
4. Run a script that produces the filled-in PDF.

## If the PDF has no fillable fields

Claude has to determine visually where the data belongs and add it as text annotations. FORMS.md says to follow these steps exactly and to perform all four of them:

1. Convert the PDF to PNG images and determine the field bounding boxes, the rectangles that mark where labels and entry areas sit.
2. Create a JSON file with the field information, along with validation images that show the bounding boxes.
3. Validate the bounding boxes.
4. Use the bounding boxes to fill in the form.

Both paths involve looking at page images. On the first path the images reveal the purpose of fields that already exist, and on the second they are where the entry areas are located.